Each morning Fatima, a client onboarding associate, opens folders of documents from new customers and checks by hand what is present and what is missing. She would like a first pass done before she sits down.

The KYC Screener is the agent for this in Claude for Financial Services, the GitHub repository anthropics/financial-services. KYC stands for "know your customer," and the agent is the one listed under the operations and onboarding function. It does three things: it parses onboarding documents, runs the rules engine and flags gaps.

Flagging is where its role stops. The README says the repository's agents do not approve onboarding and that every output is staged for human sign-off. Fatima would take the flagged gaps as draft work, and the approval decision stays with a qualified person at her firm.